**How to find configuration values when starting with the zoom-cobrowse-sdk skill**

The `zoom-cobrowse-sdk` skill belongs to the partner-built Zoom plugin in the anthropics/knowledge-work-plugins repository on GitHub. It is a reference skill for the Zoom Cobrowse SDK, which provides collaborative browsing on the web. The skill covers browser co-browsing, annotation tools, privacy masking, remote assist and PIN-based session sharing, and it is meant for use once the support workflow is clear and implementation detail is needed.

A first-time setup can draw on the skill's files in this way:

1. Read `get-started.md`, the guide that runs from credentials to a first session.
2. Open `references/environment-variables.md` when filling in a `.env` file, the file that holds a project's environment variables. The skill points to this reference for the standardized `.env` keys and for where each value can be found.
3. Turn to `concepts/jwt-authentication.md` for token generation and security. It covers the SDK Key versus the API Key, `role_type` and claims. The skill also sends keyword searches for "JWT" or "token" to this file.
4. Follow `examples/customer-integration.md` to add the SDK to a website, and `examples/agent-integration.md` to set up the agent portal by iframe or npm.

If a session reports error 2001 (`TOKEN_INVALID`), the skill lists it under auth errors and links to `troubleshooting/error-codes.md`. For anything its own files do not answer, it suggests the official documentation at https://developers.zoom.us/docs/cobrowse-sdk/ or a question on the Zoom Dev Forum at https://devforum.zoom.us/.